**Q: Do error responses need CORS headers too? MCP server, Claude Office add-ins.**

Yes. An MCP server used as a connector in the Claude Office add-ins on a third-party platform must send the allow-origin header on every response, errors included:

```
Access-Control-Allow-Origin: https://pivot.claude.ai
```

The value `*` is also accepted. If the header is missing, the add-in has no way to distinguish a `401` from a network failure. Separately, the server must answer the browser's `OPTIONS` preflight request with a 2xx status, and it must not ask for credentials on that preflight.